The `workflow_run.created` event announces a dynamic workflow run in a Claude Managed Agents (beta) session. It supplies the name and description of the run, along with the name and description of each phase, a phase being one stage of the workflow the agent wrote. Names in this event are cut to 64 characters, so a longer one appears shortened. In the Python SDK the event arrives on the session stream:

```python
for event in stream:
    match event.type:
        case "workflow_run.created":
            open_runs.add(event.workflow_run_id)
```

Here `open_runs` is a set that tracks which runs have not yet ended.